**Narrowing what an agent can reach**

A Claude Code or Agent SDK agent can be given less access than its host machine has. Its container can run with Linux capabilities dropped. Its credentials can be added by a proxy so they aren't exposed to it. Its network traffic can pass through a proxy that permits only specific endpoints. Its filesystem can contain just the directories the job calls for, ideally mounted read-only. These four restrictions follow one security principle, least privilege, under which the agent holds only the capabilities its particular task demands.